At a marketing agency, small clusters of staff keep adding Claude to multi-person Slack chats, and Owen, an Owner of the Claude organization, would like that to stop. He looks for a switch that blocks only those chats.

Claude Tag has no setting that covers group DMs alone. Either of two controls stops Claude from answering in them, and each one reaches further:

- **Turn off the Enable Claude Tag switch that covers the workspace.** Claude also stops answering in the channels that follow that switch.
- **Turn off the Allow direct messages toggle.** Claude also stops answering one-to-one DMs.

Owen's teams depend on Claude in project channels and rarely message it one-to-one, so he picks the second. At `claude.ai/admin-settings/claude-tag`, he selects **Edit** on the **Direct messages** row and turns **Allow direct messages** off. Claude is then reachable only in channels.